**Q: Cookbook memory demo, scraper bug: how many fixes did Claude suggest, and which one won?**

Three, and the third won. In the Claude Cookbook memory tool tutorial (May 22, 2025), Claude Sonnet 4.6 (`claude-sonnet-4-6`) reviewed a multi-threaded Python web scraper and diagnosed a race condition, in which threads change shared lists without synchronization. Its review offered these options:

1. A thread lock (`threading.Lock()`), which it labeled the traditional approach.
2. Thread-safe collections (`Queue` objects in place of lists).
3. Collecting results from futures in the main thread, where a future is the object that `executor.submit()` returns for a piece of submitted work.

Claude called Option 3 the best and cleanest approach, and it built the complete corrected `WebScraper` class on that option.